Type A assumptions, in the Risk Assessment and Assumption Analysis skill of Anthropic's Bio-Research plugin, are assumptions about biological reality. They are facts about the world that either are or aren't true, and they won't change while the project runs. The skill's examples are that new cell types exist beyond those currently known, that a particular gene regulates the process under study, that two proteins physically interact, that a pathway functions in the organism of interest, and that the biological effect size is detectable.